**How to back `@` autocomplete with your own file index in Claude Code**

Typing `@` in the Claude Code prompt brings up file path suggestions. By default they come from the built-in file suggestion, which uses fast filesystem traversal. A large monorepo may do better with project-specific indexing, such as a pre-built file index, and the `fileSuggestion` setting lets your own command supply the suggestions instead.

1. Write a script that reads the query and passes it to your index. Claude Code sends JSON on stdin whose `query` field holds what has been typed so far, for example `{"query": "src/comp"}`. Replace `your-repo-file-index` with your own file search command:

```bash
#!/bin/bash
query=$(cat | jq -r '.query')
your-repo-file-index --query "$query" | head -20
```

2. Print the results to stdout as newline-separated file paths. Claude Code displays 15 of them at most.

3. Keep the lookup fast, because Claude Code stops waiting after five seconds. The command gets the same environment variables as hooks, including `CLAUDE_PROJECT_DIR`.

4. Point the setting at the script. Its value is an object in which `type` is always `"command"` and `command` is the shell command to run:

```json
{
  "fileSuggestion": {
    "type": "command",
    "command": "~/.claude/file-suggestion.sh"
  }
}
```

5. Save the file, then type `@` and part of a path in the prompt. The suggestions now come from the script's output.

Any settings file accepts the key. Under the status line and file suggestion gates, however, Claude Code turns the command off or runs only a managed value, and it skips yours without warning.